**The policy program is installed but never starts**

Ingrid supports a Windows fleet. She installed an executable that computes Claude Code rules and registered it in the per-user registry hive (HKCU) to try it out. Claude Code starts normally and never calls it.

The location is the cause. `policyHelper`, the Claude Code managed setting that names such an executable, is read from just one place: the managed source that Claude Code would select under `"first-wins"`, the default mode in which one selected source supplies the policy. Claude Code runs the helper only when that source is one of three:

- the macOS plist
- the Windows HKLM registry
- the managed settings file

Ingrid should move the key to the HKLM registry or the managed settings file. She also needs it to be in the source Claude Code selects, because a value in a lower-ranked source is ignored.